**Decision guide: does the application fit prompt caching?**

Prompt caching keeps frequently used context available between API calls to Claude. The questions below follow the use cases that Anthropic recommends it for.

**Does it hold long conversations?** Conversational agents can use caching to bring down the cost and latency of extended exchanges. Anthropic singles out conversations with long instructions or uploaded documents.

**Does it help people write or understand code?** A coding assistant can keep a summarized version of the codebase in its prompt, which Anthropic says improves autocomplete and codebase Q&A.

**Does it process large documents?** Complete long-form material, images included, can go into the prompt without increasing response latency.

**Will users question a body of long-form content?** Books, papers, documentation and podcast transcripts can be embedded whole in the prompt, after which users ask their questions. Anthropic calls this talking to the content.

**Does it depend on a detailed instruction set?** Extensive lists of instructions, procedures and examples can be shared to shape Claude's responses. Anthropic notes that developers often include just a few examples in a prompt, and says that with caching they can get better performance from dozens of diverse examples of high-quality outputs.

**Does it search or call tools over many steps?** Agentic search and tool use involve multiple rounds of tool calls and iterative changes. Each step typically needs a new API call, and Anthropic lists these scenarios among those whose performance caching can enhance.